A clinic student who is starting legal research can get a roadmap from Anthropic's legal-clinic plugin (anthropics/claude-for-legal) that lists statutes to check, areas of case law and search terms. The plugin labels these "leads, not authoritative cites," and the command is `/research-start [issue]`. A different need, internal analysis of a case, is met by a memo in IRAC format that flags the gaps in research; students request it with `/memo`.